**Archiving endpoints of the Zoom Whiteboard API**

Archiving is a three-operation tag in the Zoom Whiteboard API, and every operation in it is a `GET`. The calls list whiteboard sessions, list the activities of one session, and download a whiteboards activity file. In the Zoom plugin's Whiteboard reference, the path parameter for a session is spelled `seesionId`, as shown here.

```
GET /whiteboards/sessions
GET /whiteboards/sessions/{seesionId}
GET /whiteboards/sessions/activity/download/{path}
```